**`max_tokens` limit for non-streaming calls in the Anthropic Python SDK**

`max_tokens` caps the length of a Claude Messages API response. In the Anthropic Python SDK, values above about 21k require streaming. A call that does not stream has to keep the parameter under that threshold. A setting of 20000 is large while still fitting beneath it, as in this non-streaming request:

```python
response = client.beta.messages.create(
    model="claude-opus-5-6",
    messages=[{"role": "user", "content": prompt}],
    max_tokens=20000,  # Python SDK requires streaming for max_tokens above ~21k
)
```